**Giving Claude access to company content stored in Box**

An organization that runs Claude Desktop on third-party inference and keeps its content in Box can let Claude work with that content. The setup needs an OAuth client, which a Box admin creates, and a script on every device that provides the client's secret, called the client secret helper script. With both in place, Claude Desktop reaches Box through Box's remote MCP server, whose URL is `https://mcp.box.com`.